Monthly API credits from a Claude Max, Ultra, or Team plan act as a stopping point when the linked Claude Console organization has no other credits. After they run out, API requests stop until the next monthly credits arrive. Usage is never charged to the Claude plan. To keep going, buy credits or turn on auto-reload in the Console.